A quality manager at a machining plant has read the investigation blaming a steel vendor and agrees with it. She wants her sign-off recorded so that purchasing can begin looking for another source.

In the claude-for-manufacturing plugin, that sign-off travels inside the supplier-caused flag, the payload that the `root-cause-capa` skill emits and the `supplier-quote-request` skill consumes. Three fields implement rule 8 of the plugin's contracts. `approved_by` is a string or null naming the human owner who confirmed the determination, and `approved_at` is a timestamp with zone or null. Both are required to act. `approval_state` is a required enum with the values `draft`, `approved` and `rejected`. The approval is part of the payload because blaming a vendor is a commercially significant claim.

```yaml
approved_by: "Priya Raman, Quality Manager"
approved_at: 2026-09-08T11:40:00-04:00
approval_state: approved
```